**Two engineers attribute a session's spend**

Mira and Tomas had used dynamic workflows in Claude Managed Agents (beta, header `managed-agents-2026-04-01`). Their agent had written two workflows, programs that run many agents, and executed each as a workflow run in one session. Tomas wanted to know which run had used more.

"Where's the per-run fee?" he asked.

"There isn't one," Mira said. "A run carries no price itself. Its agents' tokens are billed like any other tokens in the session, each model at its own rates, and its model requests count against the session's budget."

"So I need token counts per run."

"List the session's threads over the API. Feed each response's `next_page` back as `page`, and stop when it's `null` or missing. Group the threads by `workflow_run_id`, ignore any that lack `usage`, and add up the token counts."

"Both runs are over. Aren't their threads gone?"

"Archived threads stay in the list with status `terminated`, so finished runs are covered."

Tomas pointed at `list_cost`. "Adding these looks quicker."

"You can, but the total leaves out session runtime, and every figure was rounded on its own."

The first run turned out to be the larger, and Tomas asked to read the workflow behind it. Mira explained that a client doesn't see a workflow's code, though it can ask the agent for the workflow. Two other things stay hidden too: the tool calls that the agent makes to start and manage runs, and the result that each thread returns to the workflow. Tomas sent the agent a `user.message` asking for the first workflow.